**How to make a first change through the Claude Tag API**

These steps set one Slack channel up with the beta Claude Tag API and cover the access errors that can appear along the way.

1. **Use the right kind of credential.** It must be a scoped API key that is bound at the organization level. Any other credential receives HTTP 403 with the code `organization_level_scoped_api_key_required`.

2. **Check the key's scope.** The scope `write:claude_tag` is needed for a change and `read:claude_tag` for a read. When the key lacks the scope that the request needs, the response is HTTP 403 with `api_key_scope_missing`.

3. **Confirm that the organization accepts API changes.** Where changes through the Claude Tag API are not enabled for the organization, the API returns HTTP 403 with `claude_tag_writes_not_enabled`. This code describes the organization, not the key's scope.

4. **Call Set Up Slack Channel.**

   ```
   POST /v1/organizations/claude_tag/slack_channels
   ```

   The endpoint sets the channel up for Claude Tag and returns it along with its identifier. Including `settings` is optional; if it is sent, the API applies it as an update would.

5. **Repeat the request when unsure.** There is no need to find out first whether the channel was set up some other way. If someone set it up in claude.ai, if Claude's first use in the channel did so, or if an earlier request did, the response is the existing channel.